A grant-reporting app pastes shell output into a brand-new chat with Claude, dropping the request that produced it.

With the Claude API's bash tool, output returns inside the same conversation. Call `client.messages.create` again with identical `tools`, and send the original question, the assistant's `tool_use` block (its command request) and a `user` message holding a `tool_result` with the matching `tool_use_id`. In the Python SDK:

```python
client = anthropic.Anthropic()

response = client.messages.create(
    model="claude-opus-5-6",
    max_tokens=1024,
    tools=[{"type": "bash_20250124", "name": "bash"}],
    messages=[
        {"role": "user", "content": "List all Python files in the current directory."},
        {
            "role": "assistant",
            "content": [
                {
                    "type": "tool_use",
                    "id": "toolu_01A09q90qw90lq917835lq9",
                    "name": "bash",
                    "input": {"command": "ls *.py"},
                }
            ],
        },
        {
            "role": "user",
            "content": [
                {
                    "type": "tool_result",
                    "tool_use_id": "toolu_01A09q90qw90lq917835lq9",
                    "content": "analysis.py\nprocess_data.py\n",
                }
            ],
        },
    ],
)
```

Claude then either asks for another command in the same session or finishes its answer. The application repeats running and returning for as long as `stop_reason` is `tool_use`.